**Q: I'm new to this. When I type a question into the Python MCP tutorial chatbot, what actually happens, and who runs the tools?**

Claude picks the tools and the client runs them. The Python client from the Model Context Protocol (MCP) tutorial adds your query to the conversation and sends that conversation, with the tool descriptions, to Claude (the tutorial uses `claude-haiku-5-5`). Claude decides which tools to use, if any. The client executes the requested calls through the MCP server and sends the results back to Claude.

That cycle of deciding, executing and returning results repeats while Claude keeps asking for tools. The limit is `MAX_TOOL_TURNS` rounds, a constant set to 10 in the tutorial. Claude then provides a natural language response, and the client displays it to you.